**A colleague left, and now their migrated Claude Security project belongs to someone random. Can I reassign it?**

The choice wasn't random. A move to the new Claude Security experience normally keeps a project's owner and sharing, but if the owner had already left your organization, the project went to someone it was shared with, or to an organization owner. To hand it to another person, the current owner or someone with the "Manage all projects" permission does this:

1. Click "Share".
2. Open the role menu next to the new owner's name.
3. Click "Transfer ownership".

Claude Security is available in beta on Claude Enterprise plans.